`claude-fable-5-2` and `claude-mythos-5-2` are the only values the advisor's `model` can take when Claude Fable 5.2 is the executor in the advisor tool, a beta feature. Any other advisor returns a 400 error. That includes Claude Opus 5.5 and Claude Fable 5.1, both of which a Claude Opus 5.5 executor accepts. Claude Mythos 5.2 is available only to organizations verified through Anthropic's verification programs.